`fallback_message` is an entry type in `usage.iterations`, the list of model attempts in a Claude API response under server-side fallback (beta, header `server-side-fallback-2026-07-01`). That feature retries a refused request on another model, and a `fallback_message` entry signals that such a fallback model ran. The top-level `model` field names whichever model produced the returned message. A turn that the requested model answered has no `fallback_message` entry and no `fallback` blocks in `content`.